**Worked example: announcing a new feature with Postiz**

Suppose a developer wants to announce a new feature on social media and has the Postiz plugin installed in Claude Code. Postiz is a social media automation plugin that supports 28+ platforms, among them Facebook, Instagram, TikTok, YouTube, Reddit, LinkedIn and X.

The developer first sets the `POSTIZ_API_KEY` environment variable, the setup step that comes before any prompt. Requests to the plugin are then made in natural language. To confirm which accounts are available, she types:

```
List all my connected social media integrations
```

With LinkedIn and X connected, she writes the main request:

```
Schedule a post to LinkedIn and X for tomorrow at 9am announcing our new feature
```

This prompt draws on two Postiz posting features. It names two platforms, and Postiz offers multi-platform posting with a single command. It also names a time, and Postiz schedules publishing with precise timestamps.

If the announcement is too long for one post, she can use a threaded post: a main post with follow-up comments, where per-comment media lets an individual comment carry its own attachment. The marketplace listing suggests this prompt:

```
Create a multi-platform campaign with a main post and follow-up comments
```

Reddit has settings of its own, such as flairs. Before posting there she uses the plugin's platform-specific settings discovery:

```
What Reddit flairs are available for my connected subreddit?
```

The same discovery feature finds YouTube playlists, which would be the setting to look up if the announcement also went to YouTube.